Claude Platform on AWS serves the beta Archive a Credential endpoint at the host `aws-external-anthropic.$AWS_REGION.api.aws`. A `POST` to the path below archives a credential in a vault. The request sends `anthropic-version: 2026-10-21`, `anthropic-beta: managed-agents-2026-04-01` and a workspace ID in `anthropic-workspace-id`.

```bash
curl https://aws-external-anthropic.$AWS_REGION.api.aws/v1/vaults/$VAULT_ID/credentials/$CREDENTIAL_ID/archive \
    -X POST \
    -H 'anthropic-version: 2026-10-21' \
    -H 'anthropic-beta: managed-agents-2026-04-01' \
    --aws-sigv4 "aws:amz:$AWS_REGION:aws-external-anthropic" \
    --user "$AWS_ACCESS_KEY_ID:$AWS_SECRET_ACCESS_KEY" \
    -H "x-amz-security-token: $AWS_SESSION_TOKEN" \
    -H "anthropic-workspace-id: $ANTHROPIC_AWS_WORKSPACE_ID"
```